**Q: I assumed bypass mode meant few prompts, but with `permissions.blockReadsOutsideWorkingDirectories` on, Claude Code now asks about Bash commands it used to run. What happened?**

The setting became stricter in Claude Code 2.1.327 (November 17, 2026), and the change reached bypass mode too. That release changed `permissions.blockReadsOutsideWorkingDirectories` in three ways:

- It asks about more Bash commands in bypass and auto modes.
- It denies some Bash commands in auto mode.
- It refuses more Bash commands that name a path under a Read or Edit deny rule, where it used to ask.

The extra prompts in bypass mode come from the first change. If a command naming a path covered by a deny rule is refused with no prompt, the third change is the likely cause.